**How to ask Claude about Canadian mortgage rates with Ratehub Mortgage**

1. **Add the plugin.** Ratehub Mortgage, a plugin for finding and comparing Canada's best mortgage rates, appears in the Claude marketplace at claude.com/marketplace/plugins/ratehub-mortgage. Use the "Add to Claude" link on that page, which opens in a new tab.

2. **Start from a suggested question.** The plugin's listing offers three prompts to try:
   - "What are the lowest mortgage rates in Ontario right now?"
   - "What is the best 5-year fixed rate from top 6 banks?"
   - "Show me the best variable rate options for a $600K mortgage in B.C"

   The first prompt narrows the search by province. The second specifies a term, a rate type and a group of banks. The third combines a rate type, a mortgage amount and a province.

3. **Give your own details.** Results can be customized by home price, down payment and location. Ratehub says that doing so produces personalized mortgage rates that the user can actually qualify for.

4. **Know the tools behind the plugin.** Ratehub Mortgage provides four tools:

```
get_heloc_rates
get_purchase_rates
get_refinance_rates
get_renewal_rates
```

Every name begins with `get_` and ends with `_rates`. The middle word is what differs: heloc (HELOC stands for home equity line of credit), purchase, refinance or renewal.